At a fitness app company, a customer experience lead named Tomás keeps hearing different stories. The support queue suggests one problem, the sales team's recorded calls suggest another, and the app store ratings point somewhere else. He would like one place to ask what customers are actually saying.

With Enterpret connected through the Claude marketplace, he can put that question to Claude across five kinds of channels: support tickets, sales call transcripts, app reviews, NPS and CSAT surveys, and Slack. This works because Enterpret unifies all of them in what it calls the customer context graph, a single structure belonging to the user's own Enterpret setup. Tomás asks in Claude what customers are saying, and the question covers every channel held in that graph together.